Before launch, a hospice software team wants a nurse who doesn't write code to judge Claude's summaries of real visit notes. The shortcut on the table is to give her a login to Anthropic's web dashboard and let her paste the notes there.

That dashboard is the Claude Console, and processing protected health information (PHI) through its interface is not covered under HIPAA readiness, the arrangement that lets an organization with a signed Business Associate Agreement (BAA) handle PHI on supported Claude API features. The confusion is understandable, because enabling HIPAA readiness from Console settings is supported. Turning it on there doesn't extend coverage to usage through the Console.

The team can instead build a small review screen that calls eligible features of the Claude API (`api.anthropic.com`) from its HIPAA-enabled organization, and keep patient notes out of the Console interface.